**Authenticating a self-hosted runner to a proxy with a fast-rotating token**

Some corporate egress proxies want a `Proxy-Authorization` header on each connection, and the token may change too often to embed in the `HTTPS_PROXY` URL. In a Claude Code self-hosted environment (public beta, Team and Enterprise plans), keep the proxy's URL in `HTTPS_PROXY` or `HTTP_PROXY` and give the runner a separate place to obtain the header value. That place is named with `--proxy-authorization-command` or `--proxy-authorization-file`, or with the environment variable equivalent of either flag. The flags need Claude Code v2.1.238 or newer.